**Stability of a Linked billing integration**

Before relying on Linked billing to charge Claude API requests to customers' Claude organizations, a developer should expect that the endpoints it calls, the parameters it sends and the behavior it observes can all change. Suitability for production is not assured. The Service Specific Terms apply, along with the developer's agreement with Anthropic, for example the Commercial Terms of Service. These conditions hold because the feature rests on Claude Platform OAuth, prerelease software classed as a Beta Service.